**Airtable, Google Drive and Miro connectors for interview synthesis**

Connectors let Claude Cowork work directly with your systems. You add one for each tool you want Claude to use, and you control permissions and access. Three apply to user-interview synthesis. Airtable reads the research tracker, so findings, participants and tags stay linked to the sessions they came from. Google Drive reads transcript docs from the study folder and writes the findings doc back. Miro, which is optional, drops the themes onto a board as sticky clusters for the workshop debrief.